**Annotated shell session: closing out two parallel flows**

A developer is running two `/claude-api hillclimb` flows at once, `triage` and `summarize`, each improving a Claude app against its own eval. Both live under `.claude/hillclimb/`. In the commands below, `$SKILL` stands for the claude-api skill's base directory, because the builder paths are relative to it. `bun` works in place of `node`.

```bash
ls "$SKILL/shared/evals/report/"
```

The listing settles which builder to use. `build-report.mjs`, the full viewer, wins whenever it is present; `build-report-lite.mjs` is for when it is absent. Here the full viewer exists.

```bash
node "$SKILL/shared/evals/report/build-report.mjs" .claude/hillclimb/triage/ --check
```

`--check` looks for the usual trace-format mistakes without rendering a report. A correct trace is a JSON list of `{role, content}` turns.

```bash
node "$SKILL/shared/evals/report/build-report.mjs" .claude/hillclimb/triage/
```

The `triage` runner has exited, so its report is safe to build. The developer opens one transcript and confirms that it shows as separate turn cards. One undivided block of text would mean the trace is malformed.

The `summarize` runner is still appending results, so the developer waits. A build at this point would score the new variant on only the cases finished so far. Once that runner exits:

```bash
node "$SKILL/shared/evals/report/build-report.mjs" .claude/hillclimb/summarize/
node "$SKILL/shared/evals/report/build-report.mjs" --index .claude/hillclimb/
```

The last command writes an `index.html` that links to both flows' reports. On a machine with only the lite builder, neither `--check` nor `--index` is available, since both are full-viewer features.